Kwame, a platform engineer, configured a header on a plugin entry because his file server expects it. His main domain redirects zip requests to a storage service on another domain, and the logs there show requests arriving without the header.

Claude Code behaves this way for hosted marketplace files. When it downloads a `marketplace.json` catalog from a URL, or the zip for a plugin with an `archive` source, a redirect may send the request to a different origin. That redirected request carries none of the headers configured on the marketplace source or on the plugin entry.

Kwame therefore can't rely on the header reaching the second origin. His setup has to avoid the cross-origin redirect for files that require the header, or the redirect target has to serve the file without it.